**Briefing: Anthropic's Claude announcement of May 1, 2024**

Anthropic announced two updates for Claude on May 1, 2024. The first was the Team plan, a paid subscription for groups. The second was a Claude app for iOS.

**The Team plan.** With this plan, a team creates a workspace that gives its members increased usage and comes with tools for managing users and billing. At launch, Anthropic described it as "the best way for teams across industries to leverage our next-generation Claude 3 model family." The announced price was $30 per user per month, and a team had to take a minimum of 5 seats.

**The iOS app.** The app costs nothing to download. It is distributed through the Apple App Store and is open to users on every plan, Pro and Team included. According to Anthropic, it offers the same experience as Claude on mobile web. Chat history syncs between the app and web chats, so a conversation begun on one device can be continued on another.

**How the two relate.** The updates differ in price and in audience. The Team plan carried a per-user monthly fee and was aimed at groups of at least five users, while the app was a free download for all Claude users. A member of a Team workspace therefore paid no download charge for the iOS app, and neither did a Pro subscriber.